**`cache_control` and `eager_input_streaming`: two fields to watch on Bedrock**

Top-level `cache_control` turns on automatic prompt caching, and `eager_input_streaming` is the field for fine-grained tool streaming. Both features are generally available on the Claude API, Claude Platform on AWS, Amazon Bedrock, Vertex AI and Microsoft Foundry, yet each field can fail on Bedrock. The `bedrock-runtime` endpoint returns a 400 for top-level `cache_control`; use explicit breakpoints there. Older deployments (Claude Opus 4.5 and 4.6, Sonnet 4.0 and 4.5, Haiku 4.5) have returned a 400 on `eager_input_streaming`, although the docs list it for all models.